Anthropic's Claude Code webinar series uses a single registration. A person who registers once is added by Anthropic to every session in the series, so there is no need to sign up for each webinar separately. Anthropic also says that recordings will be shared, which covers registrants who cannot attend a session live.